# Migration memo: moving a Claude project from Gradle to Maven

When a Java project that calls the Claude API changes build tools, its Anthropic dependencies have to be rewritten in the new format. This memo covers a project that uses the Anthropic Java SDK plus the client-side MCP helpers, which ship as a separate add-on artifact.

**Before, in Gradle.** Each artifact takes one line:

```kotlin
implementation("com.anthropic:anthropic-java:3.27.0")
implementation("com.anthropic:anthropic-java-mcp:3.27.0")
```

**After, in Maven.** The three colon-separated parts of each Gradle string become `groupId`, `artifactId` and `version`:

```xml
<dependency>
    <groupId>com.anthropic</groupId>
    <artifactId>anthropic-java</artifactId>
    <version>3.27.0</version>
</dependency>
<dependency>
    <groupId>com.anthropic</groupId>
    <artifactId>anthropic-java-mcp</artifactId>
    <version>3.27.0</version>
</dependency>
```

A project with no add-on needs only the first Gradle line, and therefore only the first Maven entry.

**Carry over both entries.** The add-on does not stand in for the main artifact. `AnthropicOkHttpClient`, the class used to create a client, comes from `anthropic-java`, so that dependency stays whenever an add-on is present.

**Copy the version to both.** The add-on and `anthropic-java` have to be on one version. If the migration is also the moment to change from 3.27.0, change the two numbers together.

**Other add-ons follow the same shape.** Cloud platform integrations are also separate artifacts. To declare one, keep the `com.anthropic` group and the shared version, and write that add-on's artifact name where `anthropic-java-mcp` appears.

**Recheck the JDK.** The core SDK needs Java 8 or later, but `anthropic-java-mcp` states a Java requirement of its own in the client-side MCP helpers guide. Compare the JDK that the Maven build uses against that requirement as well.